Omar, a QA engineer, has a portable path working in his Claude Code plugin's JSON configuration. Now a markdown instruction file has to mention a helper script, and a bash script has to load a shared library file. He wonders whether the same technique works in those files.

It does. The plugin-structure skill in Anthropic's plugin-dev plugin shows `${CLAUDE_PLUGIN_ROOT}`, the variable for paths inside a plugin, in three places. The first is manifest JSON fields for hooks and MCP servers:

```json
"command": "${CLAUDE_PLUGIN_ROOT}/scripts/tool.sh"
```

The second is component files, meaning commands, agents and skills:

```markdown
Reference scripts at: ${CLAUDE_PLUGIN_ROOT}/scripts/helper.py
```

The third is executed scripts, where it is available as an environment variable:

```bash
#!/bin/bash
source "${CLAUDE_PLUGIN_ROOT}/lib/common.sh"
```

Omar uses the second form in his markdown file and the third in his bash script.